**First time rotating the CA and key we supplied to our tunnel. Where does the Owner come in, and what happens between?**

An Owner is needed twice, early to add the new certificate authority (CA) and late to revoke the old one. For a Claude Enterprise MCP tunnel running on a CA and key that you supplied, the sequence is:

1. Record the fingerprint of the old CA.
2. Create the new CA.
3. Add it to the tunnel with an Owner.
4. Issue a server certificate from it.
5. Check that certificate, then restart or reload the proxy.
6. Move the new `ca.key` into your secrets manager.
7. Test the tunnel with a tool call.
8. Have an Owner revoke the old CA.

Step 8 waits for a passing test, because revocation breaks requests immediately on any install still using that CA.